Halfway through a long catalog clean-up, a music licensing service condenses its agent's conversation and carries on. The developer has been counting tokens and wants `claude-opus-5-6` to know that part of the allowance is already spent.

Task budgets, a beta feature enabled with the header `task-budgets-2026-03-13`, have an optional field for this. `remaining` holds the budget remainder carried over from a prior request. It lets a developer pass their own figure forward when carrying a budget across compaction. When omitted, it defaults to `total`.

```json
"output_config": {
  "task_budget": {"type": "tokens", "total": 64000, "remaining": 40000}
}
```

One combination causes trouble: lowering `remaining` on each request while also resending the full conversation history. Claude then receives an under-reported budget, its countdown of tokens left drops faster than it should, and it finishes earlier than the budget actually allows.